**Why isn't the Anthropic SDK falling back after a refusal?**

*I read that refusal fallback is built into the SDK, so I figured it's always on. I create a plain `Anthropic()` client in Python, call `client.beta.messages`, get `stop_reason: "refusal"`, and nothing gets resent.*

Built in means that the SDK includes it, not that it is switched on. The refusal-fallback middleware is the SDK component that resends a declined request to a fallback model, and it runs only after you register it. A client created without it won't run it, which matches what you see.

Your call path is already the right one, since the middleware acts on requests sent through `client.beta.messages`. Once it's registered, keep one limit in mind: a streaming request can still deliver a refusal to your code with no second attempt.